**Q: Customer's EFS status came back `rejected`. Can I just mark them again to retry?**

Marking the user profile again won't change the result. When `programs.efs.status` on a Claude Platform user profile is `rejected`, approval for Enterprise Frontier Safeguards (EFS) was either declined or withdrawn. The status covers both cases, so a withdrawn approval shows the same value as a declined one.

Treat this customer as a customer without EFS. If your onboarding code retries by re-marking, make it stop on `rejected`. That status differs from `pending`, which means no decision yet and calls for checking again later. C# and Go expose the field as `Programs.Efs.Status`.